**Q: `APIConnectionError` from `run_eval.py` in the single-agent-loop-kit support-desk example. Cause?**

The request never left your machine. According to the support-desk runbook in anthropics/single-agent-loop-kit, `APIConnectionError` means a firewall, a proxy or Claude Code's sandbox is blocking `api.anthropic.com`. If you run Claude Code with sandboxing on, allow that host, or the eval runs that Claude Code launches will fail the same way.

The output of `evals/run_eval.py` separates two cases. A line ending in `pass` or `FAIL` means the model answered, so even a `FAIL` shows that the call went through. A line with `ERROR` means the call did not go through, and the message says why. Sort out any `ERROR` before going on.